Signing in to Claude Platform from the terminal happens through the browser, which opens once the sign-in starts. A first-time user picks a workspace as part of the process, and someone who is a member of several organizations chooses the organization before the workspace. The command that begins this flow belongs to the `ant` command-line tool and is `ant auth login`.